**Q: New to this. If I let the Claude SDK handle resuming by itself, what keeps a single turn from running up charges?**

The control is the SDK's limit on resuming requests, and you should set it. Resumable Messages (beta, header `resumption-2026-10-08`) completes one turn over several requests, and the API bills each request that it serves. When the SDK resumes automatically, its limit caps how many of those continuing requests it sends.

Per-request settings don't do this job. `max_tokens`, `server_timeout_minutes` and a server tool's `max_uses` each limit only one request. The other approach, adding up `usage` and stopping at your own limit for the turn, is for code that resumes each pause itself.